**Can Claude itself help me build a plugin or an MCP server, or am I on my own?**

Anthropic publishes two plugins for Claude Code, its command-line coding tool, that serve this purpose. The skills in `plugin-dev` walk Claude through building a plugin with you, and the skills in `mcp-server-dev` do the same for an MCP server. Both live in the `anthropics/claude-plugins-official` repository on GitHub, under `plugins/plugin-dev` and `plugins/mcp-server-dev`. An MCP server is what lets Claude reach your product or data, so `mcp-server-dev` is relevant when your plugin needs that access. A plugin that doesn't need it can be complete with no server at all.